Running agent sandboxes on infrastructure you operate yourself is possible in Claude Managed Agents (beta) through self-hosted sandboxes. If you would rather configure a cloud sandbox, the environment's `config` names the cloud type. This Python SDK call shows where the value goes:

```python
environment = client.beta.environments.create(
    name="python-dev",
    config={
        "type": "cloud",
        "networking": {"type": "limited", "allow_package_managers": True},
    },
)
```

The `"type": "cloud"` entry is what marks the environment, the agent's sandbox configuration, as a cloud one.